**Q: I've got two schedules on self-hosted Claude Managed Agents, one daily and one every 15 minutes. After a rate limit the daily one recovered on its own, but the other just lost its run. Why the difference?**

Retries depend on how often the schedule runs. When a scheduled run meets a temporary error, such as a rate limit, the self-hosted server tries again every 2 minutes for up to an hour. Your daily schedule qualified for that.

A schedule that runs more often than hourly gets no retries at all. The 15-minute schedule falls in that group, so the run that hit the rate limit wasn't attempted again.